`token_endpoint` and `token_endpoint_auth`, both inside the `refresh` block of an `mcp_oauth` vault credential in Claude Managed Agents (beta), define where and how Anthropic refreshes an MCP access token. All refresh requests go to `token_endpoint`. The field is fixed once the credential is created, so it has to be the token endpoint of the OAuth flow that issued the refresh token. The `type` under `token_endpoint_auth` is `none` for a public client, `client_secret_basic` for HTTP Basic authentication with the client secret, or `client_secret_post` for the secret in the POST body.